The head of a technical sales team notices that her people spend their evenings reading up on accounts and still walk into meetings underprepared. World Wide Technology (WWT) addressed meeting preparation with a research tool called market scan. Anthropic's case study on WWT says its sales engineers arrived at customer meetings already briefed by market scan, which handles the research behind each customer engagement. WWT had tried and failed twice to build it; the third attempt came together because business teams shaped it with Claude the way they needed it to look. A second tool, a pre-sales application that business users mostly built with Claude, was going through security review at the time. The case study expects more sellers to gain a new way to engage their customers as that application reaches more of the company.